**Q: I came across something called AWS Transform while browsing add-ons for Claude. What is it?**

AWS Transform is a plugin in the Claude plugin marketplace, listed at claude.com/marketplace/plugins/aws-transform. Its purpose is to migrate, modernize, and upgrade codebases to AWS, and it does this through guided workflows that run in several phases. The listing covers three kinds of work. The first is moving from one platform to another, such as SQL Server to Aurora. The second is upgrading language and SDK versions. The third is analyzing repositories for tech debt, security issues, and upgrade opportunities, then fixing what turns up. You start any of these by asking Claude to perform a migration or analysis task.